**Organization settings > Plugins & skills**

Organization settings > Plugins & skills, at https://claude.ai/admin-settings/skills, is the page where Owners of a Claude Team or Enterprise organization control plugins. From it, an Owner decides which plugins the organization's members can use in claude.ai and in Cowork. On Enterprise, members whose custom role includes managing the organization's libraries can work in these settings as well.